**Which credential reads an RBAC Group's Claude Code managed settings?**

*What kind of key, what scope?*

Use an organization-level Admin API key that carries the `read:claude_code_managed_settings` scope. That is the credential accepted by the Claude API's Get RBAC Group Claude Code Managed Settings endpoint, `GET /v1/organizations/claude_code/managed_settings/rbac_groups/{rbac_group_id}`, which returns one RBAC Group's Claude Code managed settings. The key can be passed as a bearer token:

```bash
-H "Authorization: Bearer $ANTHROPIC_API_KEY"
```

The right key is only one requirement. The Claude Code Managed Settings API is a beta for Claude Enterprise organizations only, and the request must also send `anthropic-beta: ce-claude-code-managed-settings-2026-10-06`.